Tomás is building a support bot on Linux, and his project lists Anthropic's Agent SDK as a dependency. He works with Claude Code's sandbox on and wants to know where to reinstall dependencies now that he has updated.

Claude Code 2.1.346 changed the sandbox on macOS and Linux to keep Claude Code's own program read-only. That matters to projects that install Claude Code or the Agent SDK themselves. For them, the Claude Code changelog says to run `npm ci`, or update that package, outside the sandbox.

So Tomás runs the reinstall outside the sandbox:

```bash
npm ci
```

He does the same whenever he updates the Agent SDK package. A teammate on macOS whose project installs Claude Code follows the same rule.